The pia-generation skill (privacy-legal plugin, Anthropic's claude-for-legal repository) says every Privacy Impact Assessment should be cross-checked against the privacy policy commitments in the plugin's config CLAUDE.md, with every mismatch flagged, since the policy or the processing has to change before launch. It lists three common kinds of drift: a feature collects data the policy doesn't list; a feature shares with an ad partner although the policy says "we don't sell data," which might be a CCPA sale; and a feature keeps data post-deletion although the policy ties retention to an active account.